Sort the outbound connections by when they are used. Provisioning and token rotation need one: the setup component reaching `api.anthropic.com` over TCP 443. Runtime needs two more. The first is cloudflared (Cloudflare's connector) reaching the tunnel edge in the IPv4 range `198.41.192.0/19` and the IPv6 range `2606:4700:a0::/44` on 7844 TCP and UDP. The second is the proxy (Anthropic's routing component) reaching each upstream Model Context Protocol server, with port and protocol as configured. These three paths are the network requirements of MCP tunnels on Claude Platform, a research preview.